A regional director runs support for customers in many countries, and staffing every language is slow and costly. She wants to know whether support vendors are working on this. In Anthropic's case study of Assembled, whose Assist product relies on Claude, co-founder John Wang described support as "time-consuming and expensive work, especially at a global scale." He said Assembled was working on leveraging LLMs (large language models) to take language barriers out of global support delivery. This was work in progress at the time of the case study, so the director should not treat it as a finished feature. The case study says Assembled aims, through its work with Anthropic, to transform customer support from a cost center into a strategic advantage that builds stronger relationships between companies and their customers.